**Minimum I need to do to keep context across Anthropic API calls?**

Two things. First, manually maintain a list of all messages in your code, covering both the user's messages and Claude's replies. Second, send the complete message history with every request.

Both steps are needed because the Anthropic API and Claude store no messages. A list that stays in your application without being sent does nothing for Claude, since each request is independent and Claude has no memory of previous exchanges. Sending only the newest message leaves out the context that a follow-up depends on. So keep appending to the list as the conversation goes on, and pass the whole list each time you call Claude.